**A slow custom tool and an unexpected 400**

Your custom tool takes a while, and when you finally post its result to a Claude Managed Agents session (beta) the server rejects it with a 400. One explanation applies to calls from a dynamic workflow run's thread: the run ended, or finished with that thread, while the call was pending. No result gets written for such a call, and confirming one too late yields a 200 that says nothing about the tool having run. These calls are void. A call pending after an interrupt is another case and might still need your answer.